`pc.create_index` creates the Pinecone index in the February 2024 Claude Cookbook Python notebook "Retrieval-augmented generation using Pinecone", where `pc` is the Pinecone client and `spec` is a `ServerlessSpec` naming cloud and region. The index is called `amazon-products` and uses the `dotproduct` metric. Its `dimension` is 1024 because the notebook embeds text with Voyage's `voyage-2` model, whose embeddings have that dimensionality:

```python
index_name = "amazon-products"
pc.create_index(
    index_name,
    dimension=1024,  # dimensionality of voyage-2 embeddings
    metric="dotproduct",
    spec=spec,
)
```